`allowManagedMcpServersOnly: true` makes Claude Code's MCP server allowlist authoritative when it is set together with `allowedMcpServers` in a managed settings source:

```json
{
  "allowedMcpServers": [
    { "serverUrl": "https://mcp.example.com/*" }
  ],
  "allowManagedMcpServersOnly": true
}
```

If the setting is left off, the result is a soft allowlist: users can broaden it from any settings file, including their own `~/.claude/settings.json`. Some servers, such as those provided through `managedMcpServers`, skip the allowlist check either way.